**Q: Are there Team or Enterprise organizations that can't get Claude Meetings during the beta?**

Yes, some are excluded. While Claude Meetings is in beta, it isn't available to certain organizations, including those with zero data retention (ZDR), a HIPAA-ready configuration, or customer-managed encryption keys (CMEK). Anthropic introduced those three with the word "including" in its November 12, 2026 announcement, so they are examples of excluded organizations and not necessarily the full list. Being on a Team or Enterprise plan, where the beta began rolling out, is therefore not enough if the organization has one of these configurations.